`--token-version=1` becoming `--token-version=2` is an example of the edit that triggers token rotation for an MCP tunnel on Claude Platform (research preview) deployed with Docker Compose and programmatic access. The argument sits in the command of the `setup` service, which runs the setup component. Increment its integer before re-running that service, because the setup binary refuses to rotate when the value hasn't changed.